The `age` encryption tool, which encrypts the database backup in an upgrade of self-hosted Claude Managed Agents, overwrites existing files. Its output file, named in the pattern `cma_server-<old-version>.dump.age`, therefore needs a name that isn't already in use. Watch the backup command's output as well: a single error of any kind makes the backup unusable. In that case, fix the cause and repeat the backup before going on with the upgrade. Testing the backup to confirm that it loads is an optional extra check.